`ZoomVideoSDKVideoAspect_Original` and `ZoomVideoSDKVideoAspect_PanAndScan` are aspect modes used when rendering a share with the Zoom Video SDK for Windows. The Zoom plugin's screen share guide matches the first to screen shares, since it letterboxes with no crop and shows all content. It matches the second to camera shares, since it fills the window, although it may crop the edges.

```cpp
// For screen share - show all content
ZoomVideoSDKVideoAspect_Original  // Letterbox, no crop

// For camera share - fill window
ZoomVideoSDKVideoAspect_PanAndScan  // May crop edges
```